MCP server integration in Managed Agents, which the Claude PHP SDK exposes under `$client->beta`, splits its configuration across three objects. The agent declares the MCP server by name and URL, with no authentication included. A vault, which is a store of credentials, holds the credential for that MCP server URL. The session then attaches the vault. For an agent that declares `https://api.githubcopilot.com/mcp/`, the credential for that URL is placed in a vault, and the vault's ID is supplied when the session is created.